**Second request's answer came back first in a Claude batch**

*Is this a bug? I submitted `my-first-request` and then `my-second-request` in one Message Batch, and the results file lists the second one on top.*

That's expected. The Message Batches API can return results in any order, which might not match the order of requests at creation. Always pair a result with its request through the `custom_id` field, the unique identifier you set on each request. In Python, a dictionary keyed by `custom_id` does it:

```python
import anthropic

client = anthropic.Anthropic()

prompts = {
    "my-first-request": "Hello, world",
    "my-second-request": "Hi again, friend",
}

for result in client.messages.batches.results("msgbatch_01HkcTjaV5uDC8jWR4ZsDV8d"):
    print(prompts[result.custom_id], result.result.type)
```